**Excluding a few subagents and keeping the rest**

Sometimes nearly every Claude Code subagent type is fine to spawn and only one or two should be off limits. The `Agent(agent_type)` list in a `tools` field doesn't fit this goal, since an entry like the one below states what is permitted for an agent running as the main thread with `claude --agent`:

```yaml
tools: Agent(worker, researcher), Read, Bash
```

To shut out particular agents and allow all the others, use `permissions.deny` instead.